A platform engineer named Tomasz is building an internal dashboard in Rust. One panel should chart how his organization's Anthropic usage moves over time, and a second should show usage by person. He first tried to feed both panels from one call.

The Anthropic Rust SDK splits this across two beta organization analytics resources, and `list` is the only method on either one.

```rust
// a: UsageReportListParams
client.beta().organization().analytics().usage_report().list(a).await
// b: UserUsageReportListParams
client.beta().organization().analytics().user_usage_report().list(b).await
```

For the chart, `usage_report()` calls `GET /v1/organizations/analytics/usage_report` and returns `Page<BetaAnalyticsUsageReportTimeBucket>`, a page of time buckets. For the per-person panel, `user_usage_report()` calls `GET /v1/organizations/analytics/user_usage_report` and returns `Page<BetaAnalyticsUsageUsersItem>`. The parameter types and item types differ between the two, so Tomasz needs separate handling for each panel.